**Q: Which confusion factors does `/ip-legal:clearance` cover, and does it rule on them?**

It covers eight and rules on none. The trademark skill in Anthropic's claude-for-legal repository instructs Claude to produce a flag, not a verdict, for each factor, stating what cuts each way and where the uncertainty lies. The factors are:

1. Similarity of marks, with sight, sound and meaning considered together.
2. Similarity of goods or services.
3. Channels of trade, meaning where each side sells or would sell.
4. Sophistication of consumers.
5. Strength of the prior mark.
6. Intent to trade on goodwill.
7. Actual confusion, shown by misdirected inquiries, surveys, reviews or social posts.
8. Likelihood of expansion, also called bridge-the-gap: whether either user is likely to expand into the other's lane.